**Valuation sanity checks in initiating-coverage: how many, and which ones?**

Seven, and Task 3 (Valuation Analysis) of the initiating-coverage skill in anthropics/financial-services tells Claude to always perform them:

1. Historical multiple, against the company's own trading range.
2. Peer comparison, testing any premium or discount against fundamentals.
3. Implied growth at the current price.
4. Market cap reasonableness.
5. Terminal value as a share of enterprise value.
6. Reasonableness of WACC, the weighted average cost of capital.
7. Implied returns from the current price to the target over 12 months.

Performing these checks also appears in Task 3's overall quality checklist and among its success criteria.